The server sizing guideline for dynamic workflows (beta) on self-hosted Claude Managed Agents applies when workflow runs often come near 128 concurrent workflow agents, the most that one server runs with the default `scheduler.max_concurrent_turns`. A workflow run is the background execution of an agent-written script that starts many agents. Under that load, each server should have 4 vCPUs and 8 GiB of memory. Deployments that use the Files API add 1 GiB of memory on top.